**Briefing for technical leaders: what the Code Modernization Playbook offers**

*Audience.* Anthropic wrote the Code Modernization Playbook with technical leaders in mind.

*What it promises.* The playbook sets out to deliver two things. The first is a set of actionable strategies for spotting modernization opportunities that have a high return on investment (ROI) and that align with strategic business objectives. The second is guidance on building business cases compelling enough to win executive buy-in and funding. Such a case, in the playbook's approach, quantifies two sides: the costs of inaction and the value of transformation.

*The argument about inaction.* The first chapter, "Modernize – or get left behind," holds that the upkeep of technical debt is only part of what a company pays when it chooses not to re-architect its software stack. That choice, the chapter says, is a fundamental threat to the company's competitive advantage.

*The argument about transformation.* The playbook pointed to the arrival of tools like Claude Code, which it described as drawing on advanced coding models such as Sonnet 4 and Opus 4.1. It called their emergence "a paradigm shift in how organizations approach legacy system transformation." It credits these tools with three abilities:

- understanding context across entire codebases;
- preserving critical business logic during migrations;
- generating comprehensive documentation where none existed before.

These are Anthropic's own claims about the tools, made in support of the approach that the playbook names agentic code modernization.